**Exercise: one shared thinking setting, three Claude models**

A Python application uses the Claude API for three features. Ticket tagging runs on Claude Haiku 4.5, report drafting on Claude Sonnet 4.6, and code analysis on Claude Opus 5.6. An engineer defines two settings:

```python
ADAPTIVE = {"type": "adaptive"}
BUDGET = {"type": "enabled", "budget_tokens": 10000}
```

`ADAPTIVE` selects adaptive thinking, where Claude thinks when the request calls for it. `BUDGET` selects extended thinking, which sets a fixed thinking budget.

**Questions**

1. Which setting does ticket tagging use?
2. Can code analysis use `BUDGET`?
3. Report drafting moved to `ADAPTIVE` last week. How does it go back?
4. What did that round trip do to the prompt cache?

**Answers**

1. `BUDGET`. Extended thinking is the only kind Claude Haiku 4.5 has, so the budget stays until the feature moves to a model with adaptive thinking. Claude Opus 4.5, a deprecated model, has the same limit.
2. No. Claude Opus 5.6, like every Claude 4.7 or later model, returns a 400 error for `"enabled"`.
3. Pass the earlier budget again, making the change between turns. Extended thinking is deprecated on Claude Sonnet 4.6 and Claude Opus 4.6, but this request works on both:

```python
import anthropic

client = anthropic.Anthropic()

response = client.messages.create(
    model="claude-sonnet-4-6",
    max_tokens=16000,
    thinking=BUDGET,
    messages=[{"role": "user", "content": "Draft a weekly sales report outline."}],
)
```

4. Each switch caused a miss on the request that followed it: one on the way to `ADAPTIVE` and one on the way back. The cached prompt includes the thinking settings, which is why changing them has this effect.